**Why are my coworkers' email addresses in our Terraform state?**

*I'm fairly new to this. I opened the state for our Anthropic setup and found names and emails that I don't remember typing anywhere. Where did they come from?*

Look for a data source named `anthropic_organization_user` or `anthropic_organization_users` in your configuration. A data source is a block that reads existing information into Terraform. When a configuration for the Anthropic Terraform provider (in beta) uses either of these two, state holds organization members' names, emails, and roles. Terraform state is plain text, so whoever can open the state can see those member details along with the rest of what it records about your organization, such as the layout of workspaces and service accounts.